**Q: My understanding is that matter intake in claude-for-legal's litigation plugin does more than record-keeping and actually runs the conflicts check. True?**

True. In the litigation-legal plugin of Anthropic's claude-for-legal repository, intake (`/litigation-legal:matter-intake`) does three jobs. It runs the conflicts check, it sets up `matter.md` and `history.md`, and it writes the `_log.yaml` row that the brief-section-drafter skill reads before drafting. That skill tells Claude not to proceed on a matter that hasn't been through intake, and it names two consequences of skipping the step: the work ends up in an unmanaged location, and the firm's conflicts discipline is bypassed.